**Voice dictation stopped working in my Claude Code VS Code extension, and a cloud session got refused partway through. I do have `CLAUDE_CODE_DISABLE_NONESSENTIAL_TRAFFIC` set. Is that related?**

Both symptoms match changes made in Claude Code 2.1.336. That release made voice dictation in the VS Code extension unavailable while `CLAUDE_CODE_DISABLE_NONESSENTIAL_TRAFFIC` is set, so the missing dictation is expected behavior with your configuration.

Cloud sessions are affected by the same variable. With it set, they can be refused in VS Code once a chat has started. The changelog says "can be refused", so it is a possibility rather than something that happens every time. Its advice for this case is to open those cloud sessions on claude.ai/code instead.